**Opening a side chat in any Claude Desktop session type**

Whether a Code tab session in Claude Desktop is local, SSH, WSL, or cloud, you can put a question to Claude away from the main thread by opening a side chat. Windows users press **Ctrl+;**, and macOS users press **Cmd+;**. As an alternative to the shortcut, enter this command in the prompt box:

```
/btw
```